A long job that should finish sooner, such as repeating one step across many records, can be handed to many agents working in phases on the server. So can work that divides into many pieces or proceeds in parallel. Progress is visible phase by phase, and every thread in the run is readable. In Claude Managed Agents (beta, outside Amazon Bedrock) this capability is called dynamic workflows, enabled by `"workflows": {"type": "enabled"}`, and the agent's `system` prompt tells it which tasks warrant starting a run.